Wide swings in a baseline's scores from one repeated run to the next make an eval a poor place to iterate on a Claude-powered app: an apparent gain looks the same as ordinary fluctuation. The developer can run more reps or move to a steadier slice of cases. When several evals or slices are available, one that already stays stable at small rep counts has the advantage. Stability of this kind counts toward the selection rule for hill-climbing, which is to choose the option with the most signal per token.